`UpdateComplianceSettings`, `UpdateAccountWorkspacePolicy`, `GetAccountWorkspacePolicy` and `GetAccountPrograms` are the organization-level `aws-external-anthropic` actions in a custom IAM policy for setting up Enterprise Frontier Safeguards (beta) on Claude Platform on AWS. The first changes the Compliance API setting. The second changes your organization's policy for new workspaces, and the third lets you see that policy. The last shows what Anthropic has approved for your organization. Allow each of them on `Resource: "*"`.